One contact in Common Room is often sent to several places by a single workflow, such as an Outreach sequence and a Salesforce export together. To tell these apart, the manager-report skill in the partner-built Common Room plugin reads the destination name. CRM record creation shows up as `exportTo…` or `create…Prospect`, and sequences show up as `addTo…Sequence`. Claude learns which names are in use with a single lookup: the `actions` metric grouped by `["sepDestination"]`, filtered with `repMetrics: ["recordsAddedToSep"]`.